**Retrying malformed presentation calls**

A retry around the tool call catches the occasional malformed UI component once a commerce agent has given up the server-side schema guarantee in exchange for a token-level stream. That exchange is made by setting `eager_input_streaming: true` on the tool definition. Such failures were uncommon in Anthropic's own evals, which found schema violations "very rare on Claude Sonnet-class models and up." Both the eval result and the retry advice come from "A guide to the anatomy of effective commerce agents," published on September 2, 2026.